Signing out, uninstalling the Claude app, or taking a widget off the iPhone or iPad Home Screen won't end the runs that feed a widget made by Claude. To halt them, a person on the widgets beta (Pro, Max, or Ultra plan) can ask Claude or delete the widget itself. Deleting the widget leaves a task running if it belongs to a project or was created by the person. The remaining option is to find the widget's scheduled task under Scheduled and delete it there.